**Q: Buildkite plugin on the Claude marketplace: what does it actually cover? Just pipelines?**

Pipelines are only one part of it. The Buildkite plugin, which supplies the official Buildkite skills for AI coding agents such as Claude Code and Cursor, lists six areas in its Claude marketplace description:

1. pipelines
2. migration
3. preflight
4. agent runtime
5. CLI
6. API

So beyond pipelines, the skills extend to migration, preflight and the agent runtime, and they also take in the CLI (command-line interface) and the API. The listing at claude.com/marketplace/plugins/buildkite gives these areas in one line: "pipelines, migration, preflight, agent runtime, CLI, and API".